# Claude Duet: An Introduction

Claude Duet is a proactive agent from Anthropic, released as a research preview and powered by Opus 5.5. The word "proactive" describes how it relates to its user: a person hands work off to Claude Duet through messages, and Claude Duet also reaches out on its own when something needs that person's attention. It accepts tasks of all sizes, continues working while the user is away, and waits for the user's ok when it matters.

## Where the work happens

Claude Duet does its work on its own computer in the cloud, through the apps that the user has connected. When a job is finished, or when it reaches a point where the user has to decide something, it sends a message. The agent is always on, but Anthropic says that it uses good judgment about when it reaches out and knows what can wait.

## The daily pattern

Each morning Claude Duet briefs the user and drafts next steps. After that it goes quiet until something needs the user. The user can also start work at any point by sending a message. Asked to set up a meeting or build a dashboard, Claude Duet carries out the task and shares the result when it is done.

## Where to open it

On phones, Claude Duet is a standalone app, available for both iOS and Android. On a computer, it opens on the web at claude.ai.